Sometimes the connector you are trying to add, a remote MCP server on claude.ai, already sits on your account yet is unusable in Claude Code. Open `/mcp` from the same project in which you issued the command and switch the connector on. A block from MCP settings or organization policy needs a different step: review `allowedMcpServers` and `deniedMcpServers`, or contact your administrator. `claude mcp add --web` signals this situation by halting with `A connector at that address is on your claude.ai account, but Claude Code can't use it`.